`dpa-review`, a skill in the `privacy-legal` plugin of Anthropic's claude-for-legal repository, checks a data processing agreement (DPA) term by term, and its aim depends on which direction the agreement runs. With a customer DPA, the skill defends operational flexibility. With a vendor DPA, it protects data. Both aims sit inside the same skill, whose results are drafts for an attorney to review.